**The agent called my custom tool and then everything paused. Who is supposed to move next, me or the server?**

You are, if the `session.status_idle` event has `stop_reason.type` equal to `requires_action`. In Claude Managed Agents that value means the agent is waiting on a client-side event. For a custom tool, run it and send a `user.custom_tool_result`. For a tool call whose `evaluated_permission` is `'ask'`, send a `user.tool_confirmation`. Keep reading the stream afterwards; breaking out of the loop here abandons a turn that is still in progress.

One exception applies to self-hosted sandboxes. When such a session is `requires_action`-idle and no tool call is pending, there is nothing for you to answer, and the state signals that the worker failed its work item.